**Briefing: the log-email happy path in crm-autopilot**

Anthropic's small-business plugin, published in the GitHub repository anthropics/knowledge-work-plugins, contains a skill called crm-autopilot. Among the skill's reference files is a worked example of logging an email thread to a deal that already exists in HubSpot. The example uses made-up sample data and is labelled the "happy path", meaning the case without complications: the contact is already in HubSpot, the deal resolves unambiguously, and the activity logs cleanly.

The skill's behavior in the example runs through six steps in order:

1. Identify intent
2. Gather context
3. Resolve contact and deal
4. Execute
5. Approval gate
6. Report

Step 5 is short in this scenario. An approval gate is a point where the skill would stop for the user's go-ahead, and here the activity is written inline with no separate gate, because the user explicitly asked for the thread to be logged. The skill also has no contact creation to announce, since the contact existed before the request.

Four features of the scenario are named as what makes it the happy path. The contact has a single unambiguous deal association, so no fuzzy match is needed. The contact already exists, so the creation flow never starts. The thread's subject line, "Acme Q2 pricing follow-up", is descriptive enough to serve as the activity title as it stands. Finally, the logged summary concentrates on decisions and numbers and does not reproduce the full thread transcript.